A cleanup script that removes Slack channels through the Claude Tag API needs two steps per channel: set `enabled` to false on the channel, then remove it. The API, a beta limited to Claude Enterprise organizations, counts both the channel's own setting and an inherited one. If either leaves Claude on, the removal is refused with `400` and `slack_channel_enabled`. Only an organization with a restricted compliance configuration (zero data retention is one example) may skip the first step and remove the channel with Claude still on.